**`NameError` on `Pathname` in my upload script, and I'm also unsure what to keep from the response. I'm feeding a CSV to Claude Managed Agents from Ruby.**

Add `require "pathname"` at the top; the upload identifies the local file with a `Pathname`. From the response, hold on to `id`:

```ruby
require "anthropic"
require "pathname"

client = Anthropic::Client.new
file = client.beta.files.upload(file: Pathname("data.csv"))
puts "File ID: #{file.id}"
```

That `file.id` is what a Managed Agents file resource expects as `file_id`. A file resource is the hash that makes an uploaded file available to a session, for instance `{type: "file", file_id: file.id, mount_path: "/data.csv"}` in the `resources:` array of `client.beta.sessions.create`. So the order is upload first, then reference the returned ID. The upload method is part of the Ruby SDK's beta namespace.